The Kubernetes MCP Server, a plugin in the Claude marketplace on claude.com, offers what its listing calls a "Unified kubectl API for managing resources". kubectl is the Kubernetes command-line tool, and these tools carry its name as a prefix. `kubectl_get` gets or lists resources, and `kubectl_describe` describes them. `kubectl_create` creates resources, while `kubectl_apply` applies YAML manifests. `kubectl_delete` deletes resources, and `kubectl_logs` gets logs.